Say your agent pulls in a dependency partway through a task, and the environment's `packages` setting is empty. On Claude Managed Agents (beta) with `limited` networking, the install needs access to a registry, not to the full set of package manager hosts. Skip `allow_package_managers` in this situation. Find out which registry hosts the agent actually uses and put just those into `allowed_hosts` (`allowedHosts` in Java and PHP, `AllowedHosts` in C# and Go).